Signing out a membership admin on the Claude platform depends on who owns the credential. If the API key or token used with Sign Out User belongs to a person who is not allowed to sign out membership admins, the beta organization Users API refuses with HTTP status 403. That refusal is labeled `cannot_sign_out_membership_admin`.